Mateusz builds a status dashboard for a chain of bakeries. One panel should describe a particular release of the company's add-on that a manager asked about, and another should show whichever release is most recent. He would like to fetch a single record for each panel instead of a whole history.

Get Plugin Version, in the beta organization Plugins API on the Claude platform, handles both panels:

```
GET /v1/organizations/plugins/{plugin_id}/versions/{version}
```

The endpoint retrieves one version of a Plugin by its ID, or the Plugin's newest version. The path has two placeholders: `{plugin_id}` names the Plugin, and `{version}` selects which version comes back. For the manager's panel, Mateusz supplies the ID of the version in question. For the other panel, he uses the same endpoint to retrieve the newest version. Downloading a version's `.zip` archive is a separate endpoint, which adds `/content` to this path.